Session tags are labels, such as a cost code, that users can put on a local Claude Code or Cowork session, meaning one that runs on the user's own machine. They apply only when the session isn't in a claude.ai project. Tagging is limited to eligible Claude Enterprise organizations, so not every Enterprise organization has it. The Claude Compliance API reports whatever was set through its local session endpoints, in an object named `tags`.